Moving a rejected schema from Claude's JSON outputs onto a tool marked `strict: true` does not get around the rejection. The two paths go through one grammar pipeline and carry identical JSON Schema limitations. Those shared restrictions are the structured outputs schema rules: standard JSON Schema is supported, though not every feature of it. Check which model the request targets, because Claude 5.5 and earlier models differ in some rules and limits.